Even a small edit to an Agent Skill that is already in production gets the same security scrutiny as a first release. Suppose a team revises its `sales-operations` Skill: the revision is handled as a new deployment, so it needs a complete security review, and the entire evaluation suite is run before production picks it up. These two checks, full evaluation and full security review, are the conditions for promoting a new Skill version.